Whether a task involves tabular data matters less than what gets delivered. A request ending in a Word document, an HTML report, a standalone Python script, a database pipeline or a Google Sheets API integration falls outside scope. A request to fix a `.csv` with misplaced headers, build a new workbook, convert `.tsv` data to another tabular format, or edit an `.xlsx`, `.xlsm` or `.xltx` file falls inside it, because the deliverable is a spreadsheet file. That dividing line is the trigger rule in the description of Anthropic's xlsx skill, found at `skills/xlsx/SKILL.md` in the anthropics/skills repository.